The head of support at a travel agency asks a developer for past figures on agents, queues and outbound dialing. The developer needs to learn which slices of history can be pulled and at which addresses.

In the Zoom Contact Center API, the Reports V2 (CX Analytics) tag offers eight historical datasets. The endpoint inventory in the Zoom plugin for Claude (anthropics/knowledge-work-plugins) shows each one as a GET request under `/contact_center/analytics/dataset/historical/`, with the dataset name as the last path segment: `agent_performance`, `agent_timecard`, `disposition`, `engagement`, `expert_assist`, `flow_performance`, `outbound_dialer_performance` and `queue_performance`.

Three of them match this request:

```
GET https://api.zoom.us/v2/contact_center/analytics/dataset/historical/agent_performance
GET https://api.zoom.us/v2/contact_center/analytics/dataset/historical/queue_performance
GET https://api.zoom.us/v2/contact_center/analytics/dataset/historical/outbound_dialer_performance
```

Because all eight share one prefix, a single function that takes the dataset name can build every URL.